A QA tester's browser tests fail on Linux with `unshare: unshare failed: Operation not permitted` once they run confined. Anthropic Sandbox Runtime (srt) blocks new user namespaces by default, so programs that sandbox themselves that way fail with `EPERM`. This covers Chromium's and Electron's namespace sandbox, rootless podman and buildah, a nested bubblewrap or `srt`, and `unshare -r` in a build script. A root caller's command also loses `unshare -m`, `nsenter` and `ip netns exec`. A nested bubblewrap suggests a `sysctl`, which does not apply here.

The cure is `allowNestedUserNamespaces: true`, which can be given for a single command in the configuration passed to `wrapWithSandbox`. It has a price: she must treat `denyWrite` and the mandatory denies as not holding against any command run under it.